**Q: Why does Dolly run Claude through Amazon Bedrock?**

Dolly CTO Owen Morgan gave two reasons in Anthropic's Dolly case study: control over data and fit with existing operations. In his words, "Using Amazon Bedrock ensures we maintain control of data sovereignty and it fits into our existing deployment and monitoring processes." The case study says this level of control was non-negotiable for schools handling sensitive student data. Dolly, a small education company serving UK teachers, uses Amazon Bedrock, an AWS service, for model inference when Claude grades assignments, generates lesson content and creates student progress reports.